**Decision guide: which form of a number belongs on an oncall chart**

The charts reference of the claude-tag-oncall plugin, `references/charts.md`, settles several choices about how numbers are expressed. They apply to the volume graph (one incident metric over time) and the ingress/egress graph (traffic in and out at a boundary).

*Is the data a running total?* Convert it. A volume graph is plotted as a rate, and a raw cumulative count is never used.

*Per second or per bin?* Either is allowed. Events/sec is one option. With a per-bin rate, the caption states the bin-to-day conversion once.

*Where does the y-axis begin?* For counts, it begins at 0.

*Is a percentage being quoted?* Name its denominator in the same sentence, so that the reader can answer "−12% *of what*".

*Is an absolute number being quoted?* Add its load context. The reasoning given is that "most metrics breathe with the daily cycle", which makes an absolute delta at midnight a different claim from the same delta at peak.

*Is the change at a boundary being explained?* Split it by source→destination pair. Stacked areas cover the window, and ranked bars cover the spike window. In both forms the pair carrying the change is sorted to the front.

*Should pairs be ordered by size or by growth?* Order them by growth against a pre-spike baseline. Absolute size puts the biggest steady flow first every time, and that ordering says nothing about the spike.